April 14, 2026 is the date on which Anthropic gave Claude Code users a way to define repeatable cloud automations for jobs such as working through a backlog, reviewing pull requests and reacting to events. The feature was released as a research preview, and Anthropic named it routines. It was announced in the post "Introducing routines in Claude Code."